Dana runs operations for a design studio and is the Owner of its Claude Team plan. A new hire asks her where to see which apps Claude can be linked to, and Dana isn't sure whether to send him the same page that she uses when setting things up for the whole studio.

Both of them want the Connectors Directory, Claude's catalog of MCP servers (connectors), and it has two entry points. For a person's own account, the address is claude.ai/customize/connectors, which is the one to send the new hire. Owners on Team and Enterprise plans reach the directory through **Organization settings > Connectors**, at claude.ai/admin-settings/connectors. Dana uses that second page in her role as Owner and the first when she is browsing for her own account.